**Q: My Claude Desktop was on a 6.x build, and after updating it shows 18.something. Did I skip a dozen major releases?**

The jump reflects a change in numbering. Claude Desktop v18.19841.1, released on 2026-12-01, changed how versions are numbered, and the first number moved to 18. That release bundled Claude Code 2.1.334.

Some computers received 18.19841.0 first, which came with Claude Code 2.1.332, and the v18.19841.1 release notes covered that build too.

Since you came from a 6.x build, check the exact number. Anyone updating from 6.28899.6 or earlier also received the changes from 7.37095.0, so read the notes for 7.37095.0 along with those for v18.19841.1.